**I'm new to this and would love to give my workspaces a color and some labels so our team can tell them apart. Can the Anthropic Terraform provider do that?**

Yes, the `anthropic_workspace` resource has an optional argument for each. `display_color` takes a hex color code that represents the Workspace in the Anthropic Console. `tags` takes a map of user-defined key-value pairs, all strings, with one restriction: a key may not begin with `anthropic`. The provider's reference page gives this example, in which the name, color and tag values are samples to replace with your own:

```terraform
resource "anthropic_workspace" "example_workspace" {
  name          = "Workspace Name"
  display_color = "#6C5BB9"
  tags = {
    env  = "prod"
    team = "platform"
  }
}
```